An agent built on the Claude API may benefit from judging what a tool returned before it makes its next move. To encourage that, write a prompt asking Claude to reflect carefully on the quality of tool results, plan and iterate in its thinking based on the new information, and only then take the best next action. Reasoning that occurs between tool calls in this way is called interleaved thinking. Prompts can shape it as well as the thinking that precedes a response.